`phone:master` includes Zoom Phone's emergency services APIs. In the classic OAuth scopes reference of the Zoom plugin for Claude, this scope for all sub accounts' Zoom Phone information lists "Add an emergency address", "List emergency addresses", "Update an emergency address" and "Delete an emergency address". Location entries include "Batch add emergency service locations", "Update emergency service location", "List tracked locations" and "List real time location for IP phones". It is also associated with "List nomadic emergency services users".